MCP Apps, the interactive HTML interfaces that Model Context Protocol (MCP) servers return to a chat, are built on standard web primitives, so they can use any framework or none at all. The ext-apps repository includes starter templates for React (`basic-server-react`), Vue (`basic-server-vue`), Svelte (`basic-server-svelte`), Preact (`basic-server-preact`), Solid (`basic-server-solid`) and vanilla JavaScript (`basic-server-vanillajs`). The templates demonstrate recommended patterns for each framework. They are examples, not requirements.